The earnings-analysis skill in Anthropic's anthropics/financial-services repository organizes its earnings update workflow into 5 phases. Phase 1 is Data Collection, and it is allotted 30-60 minutes. The skill's main file, `SKILL.md`, does not spell out the full method for that phase. It points to `references/workflow.md` for the detailed search procedures and verification steps.